**Clearing a stale-entry warning that srt does not clear at startup**

About ten seconds is all that `initialize()` in Anthropic Sandbox Runtime (Windows, alpha) spends retrying the removal of leftover profile-grant entries, the ones warned about as `profile_stale_allow`. The retry touches only those paths, happens no more often than every six hours, covers local volumes only, and does not shut out another session that is starting. An entry on a tree too big to walk in that window therefore survives the session start, warning included. To try every such entry whenever wanted, run `srt-win profile retry-stale`.